**Q: Beyond the usual date and string functions, does the data-context-extractor skill point out anything special about individual warehouses?**

It does. The SQL dialect reference in this skill, part of the data plugin in Anthropic's knowledge-work-plugins repository, includes notes that apply to particular dialects. For Databricks, it names two Delta features: `DESCRIBE HISTORY`, and time travel with `VERSION AS OF`. For PostgreSQL/Redshift, it notes a native BOOLEAN type and says to use `TRUE`/`FALSE`. For BigQuery, it addresses NULLs in aggregations: most aggregation functions ignore NULLs, and the reference says to use `IFNULL()` or `COALESCE()`.